**Where upload recovery reaches its limits in the Claude Plugins API**

Checking whether a failed upload was stored narrows the uncertainty without always removing it. Four limits deserve a place in any client's design.

The first concerns identity. A plugin or version is attributed to you through `created_by`, which must be an `api_actor` with your key's `api_key_id`. That identifies a key and says nothing about which run used it. When several runs share the key, or when the ID is unknown to you, the version's `release_notes` must also be compared with the value you sent.

The second concerns duplicates. After a failed Create a version call, resending is correct only if none of the versions newer than your recorded baseline belongs to you. An empty search is still no guarantee. If the first attempt is stored after all, two identical versions remain on the plugin, and a single version cannot be deleted.

The third concerns name conflicts. Resending Create a plugin may return `409 plugin_name_taken`, and you cannot always adopt the plugin behind it. With no `details.plugin_id` in the response, with a plugin that is not yours, or with a `created_at` that precedes your first attempt once clock differences are allowed for, the response is a regular `plugin_name_taken` error and is handled as one.

The fourth concerns persistence. Uploads that you resend should be spaced out with backoff and bounded by a limit of your own choosing. On reaching it, stop sending and bring the `request_id` to support.